**Q: Can I smoke-test Claude in Amazon Bedrock from the terminal with my temporary AWS credentials, no SDK?**

Yes, cURL can sign the request to the `bedrock-mantle` endpoint. The `--aws-sigv4` option names the region and `bedrock-mantle`, `-u` supplies your access key ID and secret, and the session token goes in the `x-amz-security-token` header. Add the `content-type` and `anthropic-version: 2026-10-21` headers, then send a JSON body with `model`, `max_tokens`, and `messages`. This example calls `anthropic.claude-opus-5-5` in `us-east-1`:

```bash
curl https://bedrock-mantle.us-east-1.api.aws/anthropic/v1/messages \
  --aws-sigv4 "aws:amz:us-east-1:bedrock-mantle" \
  -u "$AWS_ACCESS_KEY_ID:$AWS_SECRET_ACCESS_KEY" \
  -H "x-amz-security-token: $AWS_SESSION_TOKEN" \
  -H "content-type: application/json" \
  -H "anthropic-version: 2026-10-21" \
  -d '{
    "model": "anthropic.claude-opus-5-5",
    "max_tokens": 1024,
    "messages": [
      {"role": "user", "content": "Say hi in one line"}
    ]
  }'
```